Should the picture of the screen go first in a request, or the words saying what to do? A student building a form-filling agent for her university's course registration site has been sending the picture first and wonders whether the order matters.

It does, according to Anthropic's guide "Best practices for computer and browser use with Claude" (May 13, 2026), which covers the Claude 4.6 family (Opus 4.6, Sonnet 4.6, Haiku 4.5) and Opus 4.7. In the messages content array, the text instruction belongs before the screenshot. Anthropic's reason is that the model then knows what it is looking for as it processes the image, which improves click accuracy. The recommended order is:

```python
content = [
    {"type": "text", "text": "Click on the Submit button"},
    {"type": "image", "source": {"type": "base64", "media_type": "image/png", "data": screenshot_b64}},
]
```

The guide marks the reverse order, image block first and text block second, as not recommended.